A wedding toast generator on Claude is checked for using the couple's names, rated for warmth by a judge model, and measured for length. Its developer has been squeezing all three results and the judge's comments into a single text column.

Claude Platform's hill-climbing workflow (`/claude-api hillclimb`), which tunes an app against a fixed eval, has structured fields for this in `results.jsonl`. With several metrics, `grade` is a `{metric_id: number}` dict. A plain bool or number is also accepted. Reasoning for judge-kind metrics, those scored by a judge model, goes in `explanation`, an optional dict keyed by the same metric ids:

```json
{"prompt_id": "case_09", "rep": 0,
 "grade": {"names": 1, "warmth": 8.0, "length": 3.0},
 "explanation": {"warmth": "Personal details; kind tone."}}
```

Only `warmth` has an explanation here, because it is the metric that the judge scored.